**Which spelling to use for marketplace keys across mixed Claude Code versions**

An administrator whose managed settings file is read by both newer and older Claude Code clients should write the original key names, `strictKnownMarketplaces` for the plugin marketplace allowlist and `extraKnownMarketplaces` for registering marketplaces. The alternative spellings, `allowedMarketplaces` for the first and `additionalMarketplaces` for the second, work only from v2.1.232 onward, and an older client skips them. Writing both forms in one file does not merge them: the canonical key wins.

```json
{
  "strictKnownMarketplaces": [
    { "source": "github", "repo": "your-org/approved-plugins" }
  ]
}
```